A developer at a marketing-copy company follows links from the Amazon Bedrock platform guide to learn how to give clients control over their retained prompts. The instructions he lands on talk about workspaces, while his AWS setup uses projects.

Those general pages on Enterprise Frontier Safeguards (EFS), the program for customer-controlled storage of retained prompts and responses, describe Claude Platform. A company serving Claude through Amazon Bedrock reads them with these substitutions:

| Claude Platform description | Amazon Bedrock equivalent |
| --- | --- |
| Workspace with EFS on | The end customer's project |
| Workspace without EFS | Requests sent without a project |
| Storage setup | Done through AWS |
| Getting Safety Cases | Files only |
| Alerts for new Safety Cases | S3 event notifications |

A Safety Case is raised when automated review finds possible misuse. On Bedrock its Case file appears in the bucket under `review-cases/`.